# Decision guide: which event starts a scheduled Managed Agents run?

A scheduled deployment in Claude Managed Agents (beta header `managed-agents-2026-04-01`) creates a session each time its cron schedule fires, and its `initial_events` begin that run. The list must hold at least one starting event: a `user.message` or a `user.define_outcome`. An outcome comes with a rubric, and a grader scores the run's artifact. The choice depends on what the run leaves behind.

| The scheduled run... | Start with |
|---|---|
| Produces one deliverable, such as a weekly report, a compliance scan's findings file or a dataset | `user.define_outcome` plus a drafted starter rubric |
| Produces a report, a dataset or a PR, then emails or posts it | `user.define_outcome` plus a rubric |
| Files, escalates or closes tickets in an outside system | `user.message` |
| Is conversational | `user.message` |
| Has no checkable output | `user.message` |

**The default matches sessions.** A single deliverable calls for an outcome whether a developer creates the session directly or a schedule creates it.

**Record changes give the grader nothing to score.** When the work consists of altering records elsewhere, such as escalating a ticket, no artifact exists, so a plain message is the right opening.

**Delivery does not cancel an outcome.** A run that writes a weekly report and posts it afterward has still made a report. The posting step touches an outside system, yet the artifact remains and the run keeps `user.define_outcome`.

**One extra event type is available.** Deployments accept `system.message` in `initial_events`, while a session's `initial_events` does not take it. It is an addition to the list: the requirement for a `user.message` or a `user.define_outcome` still applies.